**Checking my understanding: if an API limit only applies to some organizations, I can't turn it into a plan-time error in the Anthropic Terraform provider under the "error moved from apply to plan" exception. Right?**

Correct. For that exception, the REVIEW.md of anthropics/terraform-provider-anthropic requires that the apply fail for everyone. A limit that differs by organization, platform or enabled feature does not qualify. Even when the failure is universal, asserting it is not enough. The pull request must show the failure on the base branch, the one treated as released, in one of two ways: the configuration together with the API's error, or a test that pins it. Without that evidence, reviewers treat the new plan-time error as an ordinary breaking change and block it.